`workflows`, a member of the `multiagent_20261001` block on a Claude Managed Agents (beta) agent, controls dynamic workflows, the feature that lets the agent write workflows and start runs. Its default is enabled. Because `null` puts a member back to its default, `workflows: null` in `agents.update()` leaves the feature on. Switching it off takes the `disabled` type, and the agent stays that way until an update turns workflows on again:

```json
{"multiagent": {"type": "multiagent_20261001", "workflows": {"type": "disabled"}}}
```